Structured outputs and strict tool use can stop server-side fallback, the Claude API beta that retries refusals on another model, from making a further attempt. This applies when the requested model or a fallback model is later than Claude 5.5. Two cases hold with or without streaming. In one, the refusal follows output that didn't match the schema. In the other, the requested model accepts the schema but the API can't enforce it on the fallback model: the schema has a keyword outside JSON Schema, for example, or the request exceeds that model's schema limits, which are stricter on Claude 5.5 and earlier. The API doesn't reject such a request up front.